**No need to paste highlighted code into the prompt**

Tomas has been copying functions out of PhpStorm and pasting them into Claude Code along with the file name. The copying is unnecessary. While connected to a JetBrains IDE through the plugin, the Claude Code CLI includes the current editor selection and the path of the active file as context on each prompt. The transcript shows a line of this form when it happens:

```text
⧉ Selected N lines from <file>
```

He can highlight the function and type his question.

The sharing is automatic, so it also applies when a sensitive file such as `.env` is in the editor. To exclude such a file, he adds a `Read` deny rule for its path. Claude Code applies that rule to the selected text and the open-file notice only on a best-effort basis.